`output_config` is the Messages API parameter that carries the effort setting in Anthropic's Python ticket routing example. The value is a dictionary with an `effort` key, set to `"low"` for Claude Haiku 5.5:

```python
message = client.messages.create(
    model="claude-haiku-5-5",
    max_tokens=2048,
    output_config={"effort": "low"},
    messages=[{"role": "user", "content": classification_prompt}],
)
```

At `low` effort, Claude Haiku 5.5 handles simple, high-volume requests such as classification, which is the kind of work a ticket router sends.